Fatima looks after an internal chatbot at a publishing house. A colleague asked something that Claude declined to answer and saw only a blank reply. Their next, unrelated question then carried the declined one along, because the bot resends the whole conversation each time.

The Messages API reports a declined request through `stop_reason`, the field that says why Claude stopped, with the value `refusal`. The Python "Build an MCP client" tutorial for the Model Context Protocol (MCP Python SDK 2.4.0 or higher) records the history's length before adding the query. On a refusal it tells the user and cuts the history back, so a follow-up doesn't send the refused query again.

```python
history_length = len(self.messages)
self.messages.append({"role": "user", "content": query})
# ... inside the loop, after messages.create ...
if response.stop_reason == "refusal":
    del self.messages[history_length:]
    final_text.append("[The model declined to answer; the query is not kept in history]")
    break
```